**Q: What is Anthropic Interviewer? Is it some kind of job interview practice tool?**

No, it isn't for job interview practice. Anthropic Interviewer is a research survey tool, and the interviews it conducts are user research interviews. Claude powers the tool, which lets it carry out detailed interviews automatically and at scale.

It runs on the Claude Free, Pro and Max plans and is not currently available for commercial products such as Claude for Work and the Anthropic API. Anthropic uses the responses to learn what its users want and need, and to collect data for studying how AI affects society and the economy.